In a brewery's internal planning tool, a staff member fills in a box: "Write a script that lists batch dates for the next ten weeks." An assistant is already running in the background, and the developer has to get that sentence to it.

Claude Managed Agents (beta) takes such input as an event, a message exchanged between the application and the agent. The type for a user turn is `user.message`, and it is sent to a session, the running agent instance. In Python, with an `Anthropic()` client and an existing `session`:

```python
client.beta.sessions.events.send(
    session.id,
    events=[
        {
            "type": "user.message",
            "content": [
                {
                    "type": "text",
                    "text": "Write a script that lists batch dates for the next ten weeks",
                },
            ],
        },
    ],
)
```

Both `events` and `content` are lists, and the words go in a `text` block. When streaming the reply, make this call after the stream from `client.beta.sessions.events.stream(session.id)` has opened.